`risk_detection.serve stays off` is a startup log message on a self-hosted Claude Managed Agents server. It appears when the server is set up for several tenants, or set up to reject calls that have no workspace. Risk detection is off on such a server, so it isn't in the console. A separate cause has the same effect: risk detection is also off if you use your own authorization service.